Reluctance to answer from a sentence that is out of place in a larger text may stem from training meant to cut inaccuracies. Anthropic offered this as its belief in a December 6, 2023 article, pointing to either general or task-specific data as the cause. Part of that training mix taught the model not to answer from a document lacking sufficient information to support an answer. The model in question was Claude 2.1.